**Is the Opus 5.6 migration guide useless if we land on Opus 5.5?**

*Our lead chose `claude-opus-5-5` to replace Claude Opus 4.5, but the checklist I drafted came straight from the 5.6 guide. Do I throw it out or apply it as is?*

Neither: keep it and review each item. The Claude Opus 5.6 migration guide lists what to change when leaving Claude Opus 4.5 (`claude-opus-4-5-20251101`), which Anthropic deprecated on November 23, 2026, meaning that it was no longer recommended and had been given a retirement date. Most of those changes carry over to Claude Opus 5.5, but not every one does. To find the items that may not fit, read "What's new in Claude Opus 5.6," which explains how Claude Opus 5.5 and Claude Opus 5.6 differ, and then test your application on `claude-opus-5-5`.